**Q: How can I tell from Terraform whether spans are actually reaching my collector?**

A: Look at `delivery_health.traces` on the `anthropic_beta_telemetry_destination` resource in the Anthropic Terraform provider. It reports the most recent results of span deliveries to the destination in three read-only strings:

- `last_error` is a message describing the most recent failed delivery.
- `last_error_at` is the time of that failure.
- `last_success_at` is the time of the most recent successful delivery.

Both `last_error` and `last_error_at` are `null` until a delivery first fails, and `last_success_at` is `null` until a delivery succeeds.